**Q: Anything to hook up before my first trademark clearance with the ip-legal plugin?**

Connect a research tool. The `cold-start-interview` skill in Anthropic's ip-legal plugin (claude-for-legal repository) advises doing so before the first clearance, because it changes how citations are handled. Without a research tool, the skill says every citation is flagged as unverified. With one connected, citations are verified against a current database. How you connect depends on where you work: in Cowork, go to Settings → Connectors, and in Claude Code, authorize the tool when a skill prompts you.